**Most of our early architecture decisions were never written down and live only in my head. Does Anthropic's Founder's Playbook have advice on that?**

It does: put them in a CLAUDE.md file. Anthropic's Founder's Playbook identifies the Launch stage as the moment to document the architectural decisions made during the MVP (minimum viable product) stage, particularly those that stayed in the founder's head because there was no time to record them. The benefit it cites is continuity in work with Claude Code. Once the decisions are in CLAUDE.md, every future Claude Code session begins from a shared understanding of how the system was designed and why.